Some membership forms at a community swimming pool have boxes that accept typing, and others don't. The developer of the front-desk assistant currently asks staff to say which kind they uploaded, and staff often guess wrong.

Anthropic's example Agent Skill for PDF forms lets a script decide. An Agent Skill pairs instruction files with bundled scripts that Claude can run. In the example, `pdf/forms.md` tells Claude to check for fillable form fields first, running this from the directory that holds `forms.md`:

```bash
python scripts/check_fillable_fields <file.pdf>
```

Depending on the result, Claude follows either the "Fillable fields" or the "Non-fillable fields" instructions. When the PDF does have fillable fields, the next command runs from that same directory:

```bash
python ./extract_fields.py <input.pdf> <fields.json>
```

Because the command starts beside `forms.md`, the relative path `./extract_fields.py` refers to `pdf/extract_fields.py`.